Granted, a grant discovery plugin in the Claude marketplace, sets itself apart from other grant databases in its listing. The listing says that most databases cover the big programs, while Granted also surfaces "the long tail." It uses that phrase for niche state grants, small family foundations and hyper-local opportunities. Nonprofits never find these, the listing claims, because no single database indexes them all.